**Kept turns must be adjacent and unchanged**

Kept turns, the turns sent after a compaction block in the Claude API compaction beta (`compact-2026-09-04`), hold valid thinking on models with preserved thinking, such as claude-mythos-5-2, only if they directly follow the summarized messages. Send each kept message exactly as it appears in your history. Summarized messages must not be sent again. No message may be skipped or added between the last message that was summarized and the first message that is kept.